Obtaining the IDs that the server gave to events sent during Claude Managed Agents session creation requires a second call. The response to the create request omits whatever was supplied in `initial_events`, so the IDs cannot be taken from it. It does supply the session's own ID, and that value is the argument for the follow-up, which lists the session's events: `sessions.events.list(session.id)`.